**`ip_allowlist_too_many_changes`, but I'm well under 1,000 ranges**

I'm swapping 300 old ranges for 300 new ones in our Claude organization's IP allowlist. The list stays at 300. Why the 400?

**Answer:** You hit the limit on changes per request, which is separate from list size. One call to the Claude API's beta Replace IP Allowlist endpoint (`POST /v1/organizations/ip_allowlist`) can add and remove up to 450 ranges in total. Your swap is 300 additions plus 300 removals, or 600 changes, so it returns 400 `ip_allowlist_too_many_changes`. Make it over several requests, for example two of 300 changes each. Every request still sends the complete list you want at that step, along with the latest `ip_ranges_version`.